Sinazo Arslan's platform team keeps a spreadsheet of which Claude Code plugins people use, filled in by asking around. She already collects OpenTelemetry data from developer machines and wants the answer to come from there.

Claude Code emits two events suited to this. `claude_code.plugin_installed` is recorded for installs, for example those made with the `/plugin` command. `claude_code.plugin_loaded` is recorded for every enabled plugin when a session starts, which shows what actually runs day to day.

Her first dashboard may look incomplete, because by default both events redact or leave out the names of third-party plugins and marketplaces. Setting the environment variable `OTEL_LOG_TOOL_DETAILS=1` makes those names appear in the events, so the dashboard can list plugins by name rather than as unnamed entries.